**Q: Google Cloud shows up twice in the Claude platform list. If Resumable Messages works on one, can I treat them as the same thing?**

No. Resumable Messages, which lets a paused turn continue through a resumption token, is in beta on both under the header `resumption-2026-10-08`, but each offering has its own rules.

On Claude Models on Google Cloud (Anthropic managed), the concern is time: a request can end after 30 minutes with no token, so set `server_timeout_minutes` from 15 to 29.

On Claude Models on Google Cloud (Google managed), four other rules apply. Prompt caching requires care with field order (or a fixed `max_tokens` in the Python, Go, Java, and PHP SDKs), tokens are scoped to the Google Cloud project, batch prediction jobs can't get or send tokens, and message threads are unavailable.